**How to prepare for a model retirement on Claude Platform on AWS**

Claude Platform on AWS is the Anthropic-operated Claude API, accessed and billed through an AWS account. Anthropic launches safer and more capable models over time and regularly retires older ones, so a long-lived application should have a routine for changing models.

1. **Read the deprecation list.** Anthropic's published model deprecations show all API deprecations and the replacements it recommends. Compare the entries with the models that your application's code and configuration call.

2. **Record a baseline.** Start in the AWS Console and sign in from there to the Claude Console. It displays usage, cost, and workspaces for Claude Platform on AWS. Note the current figures so that you have something to compare against later.

3. **Look up pricing.** Anthropic's pricing information has a part devoted to Claude Platform on AWS, which includes the rates for Claude Consumption Units, a unit used in this offering's pricing.

4. **Check retention terms if you rely on Zero Data Retention (ZDR).** A ZDR arrangement might not apply to every model. Covered Models, including Claude Opus 5.6, require 30-day data retention unless your organization qualifies to use them under ZDR. Your Anthropic account representative can tell you whether it does.

5. **Test the replacement, then switch.** Run representative requests against the recommended model before you move production traffic, and return to the Claude Console afterward to compare usage and cost.

6. **Take billing matters to AWS Marketplace.** The subscription and billing are managed there, with AWS as the invoicing party.